Rotating monitoring secrets every month is policy at a dental-appointment reminder service, and its engineer is choosing a credential for the job that pushes each new secret to Claude. That secret lives in the headers of a telemetry destination, the setting that tells the Claude API where to send OpenTelemetry spans. The Claude API always refuses a Console Admin API key for changes to destinations and refuses other API keys by default. What works is signing in to the `ant` CLI as an admin, or an `org:admin` token for a service account with the admin role. The rotation job should send that token. If the job sent a key that gets refused, the destination would keep its old credentials, and deliveries would fail once the observability platform revoked them.